`risk_detection.retention_age` makes self-hosted Claude Managed Agents delete old reviews and past checks from risk detection, the feature that flags risky agent sessions. The deletion can't be undone. It starts about a minute after you apply the change, and it continues if you turn off risk detection. When `risk_detection.serve` isn't set and the server offers risk detection, the server replaces any value shorter than `672h` with `672h` and still deletes data.